**We run Claude Code cloud scheduled tasks in a self-hosted environment. Will a connector tool that needs MCP tasks work there?**

Expect the call to run without a task. MCP tasks are long jobs that an MCP server runs itself, and Claude Code's cloud scheduled tasks in self-hosted environments don't get them. Scheduled tasks that you create yourself and run in Anthropic-hosted environments can. Calls also run without MCP tasks in chats and Cowork sessions of organizations that have HIPAA or zero data retention enabled. These are examples of such cases, not a complete list. In any of them, run a tool that needs tasks from a Claude Code terminal session.